An engineering director at a logistics company hears that a neighboring team wants to add an AI helper to their chat channel. His first question is practical: where does it live, and does it change things without anyone signing off?

The product in question is Claude Tag. Anthropic's description of its webinar "Claude Tag on-call: A new teammate in your incident channel", scheduled for Oct 15, 2026, defines it as "Claude in Slack as a teammate, with people approving every action." It works inside a Slack channel, and approval of each action stays with people. The incident example planned for the webinar shows this division of work: Claude drafts a fix as a pull request, which is a proposed code change, and a person merges it.